A contract-review tool shifts its caching marker forward on every turn so that it sits on the newest clause under discussion. During an audit of lost reasoning, an engineer diffs two consecutive request bodies, sees the marker vanish from an old message, and files it as the likely culprit.

That finding is a false alarm. Preserved thinking on the Claude API lets a client send back thinking blocks, Claude's reasoning from previous turns, and a prefix check verifies that the conversation ahead of each block has not been edited. The `cache_control` markers play no part in that comparison. They can be added, moved or removed anywhere in the request without affecting the result. The engineer can leave the caching logic as it is, record it as "checked, fine" in the audit, and look at the other differences between the two bodies.